# Review: a teammate's plan for using GitHub content in a Claude project

**The plan under review.** "I'll add our monorepo to a Claude project through the GitHub integration, select every folder, and sync it once. Then I'll ask for an architecture critique and forward the answer to the team as our decision."

**Comment 1: the selection is too broad.** A small subset of the codebase is the recommended starting point, because it shows you how Claude interprets and discusses your code. The project's "Configure files" icon controls which files and folders Claude analyzes. Use it to include the files and directories central to the critique, and drop the unnecessary ones so that you keep within token limits and maintain focus.

**Comment 2: one sync isn't enough.** The "Sync" icon brings the project up to the latest version of the codebase. Refresh it periodically, and make a point of doing so before you begin a new analysis or when you know the repo has changed significantly.

**Comment 3: allow for more than one question.** If the first response doesn't fully address what you asked, follow up or request clarification.

**Comment 4: don't forward the answer as a decision.** Claude's insights are a starting point for further investigation and discussion with the team, and its work should be reviewed.

**Revised plan.** "I'll select the two folders that the critique concerns, click 'Sync' before starting, ask follow-up questions where the answer falls short, review the result, and bring it to the team for discussion."